Tomás builds per-department reports for a retailer on Claude Enterprise. His company-wide report shows Slack usage, but once he narrows it to the finance team, that column goes blank.

He is calling Get Activity Summaries (`GET /v1/organizations/analytics/summaries`, `read:analytics` scope) with `filter[]=rbac_group_id:{id}`, which scopes the series to one RBAC (role-based access control) group. On scoped responses, `claude_tag_daily_active_user_count`, `claude_tag_weekly_active_user_count` and `claude_tag_monthly_active_user_count` are null, since a Slack user who has not linked a Claude account is a member of no group.

Group scoping is one of three causes of null in these Claude Tag fields. The other two are a day that has no measured value and a request for which Claude Tag data cannot be read. Tomás should take Slack figures from the unfiltered request, and his code should accept null there as well, showing the value as unavailable.